Homeowners chat with a kitchen-renovation advisor over dozens of turns, and the app resends the whole conversation each time. Since the upgrade from Claude Haiku 4.5 to Claude Haiku 5.5, late turns show more input tokens than the visible messages seem to explain.

Part of the gap is earlier reasoning. Thinking blocks are the content blocks that hold the model's thinking for a turn. Claude Haiku 4.5 keeps only the latest turn's thinking blocks in context. Claude Haiku 5.5 keeps those from earlier turns too, and they add input tokens. This applies even when requests never set `thinking`, because adaptive thinking is on by default for Claude Haiku 5.5.

Thinking block clearing is the Claude Platform feature for removing older blocks. It suits the advisor better than rewriting history by hand, because a Claude Haiku 5.5 thinking block stays valid only while everything sent before it is unchanged.